`thinking: { type: "disabled" }` turns thinking off on Claude Opus 5, where it is otherwise on by default, but the Claude API accepts it only at effort `high` or lower. Effort is the level set through `output_config.effort`. Combining disabled thinking with `xhigh` or `max` returns a 400. These Ruby SDK arguments to `client.messages.create` form an accepted pair on Claude Opus 5:

```ruby
thinking: { type: "disabled" },
output_config: { effort: "high" }
```